**Photographing shelf labels so the prices can be read**

Rosa is building a grocery price-comparison app. Shoppers snap shelf labels, and her backend sends the photos to Claude through the Claude API to read prices. Results are poor on shaky shots, and her fix of cropping tightly around the digits made it unclear which product each price belonged to.

Anthropic's advice for image input covers both problems. Pictures should be sharp, without heavy blur or pixelation, and any text that matters has to be readable and large enough. Cutting away important surrounding detail just to make the text bigger is something to avoid.

Rosa therefore asks shoppers to retake blurry photos and to step closer to the shelf. Her crop now keeps the product name and packaging in the frame alongside the price, so Claude gets legible digits together with their context.